An IT operations manager learns that a draft NDA would require his company to destroy or hand back everything the other side shared. Copies will also sit in routine nightly backups, so he asks the contracts manager whether the wording leaves room for that.

The nda-review skill in the commercial-legal plugin of Anthropic's claude-for-legal repository calls this the backup and archival carveout. It tells Claude to check whether the destruction/return clause includes an exception for standard backup and archival retention systems. Teams differ here, the skill notes: some require the carveout and will push to add it, while others accept an NDA without it. Claude is therefore directed to apply the team's own playbook position from `~/.claude/plugins/config/claude-for-legal/commercial-legal/CLAUDE.md`, and to ask if the playbook doesn't address the point.